**Your review framework as input to Claude Cowork**

A review framework, such as an engineering career framework file, sets out an organization's levels and competencies. When a manager gives that framework to Claude Cowork, every performance review draft maps to those levels and competencies rather than to a generic ladder. Cowork reads the framework from the working folder, so placing a file like `eng-career-framework.pdf` there is how it is supplied.